**Our agent-written pricing reports come back with unsourced numbers and leftover TODOs. Can I make Claude Managed Agents check for that?**

Yes, by writing those checks into the rubric of a `user.define_outcome` event, which the harness grades each iteration against. A text rubric's `content` is just a string, so Markdown bullets work. This starter for a competitor-pricing report covers both complaints and is meant to be tuned:

```python
STARTER_RUBRIC = """# Report rubric - starter, tune the criteria
- Output is a single `report.md` in /mnt/session/outputs/
- Every claim cites a source URL
- Includes a summary table with one row per competitor
- Prices are current as of the run date and each row says where it was read from
- No placeholder text, TODOs, or empty sections remain
"""
```

Pass it from Python as `"rubric": {"type": "text", "content": STARTER_RUBRIC}`.